**I'm new to this. Claude made an output file with the code execution tool, and now I'd like it on my laptop. Where do I find it, and how do I save it in Python?**

Look in the Messages API response that created the file. Its `bash_code_execution_tool_result` content block contains the generated file's `file_id`, the unique identifier that the Files API uses for that file. Pass the ID to the download method in the Python SDK, then write the result to disk:

```python
file_content = client.files.download(file_id)

file_content.write_to_file("downloaded_file.txt")
```

The first call fetches the content, and `write_to_file` saves it under the name you give. This works for files produced by skills or the code execution tool. It doesn't work for files you uploaded, which return a 400 error on download.